**Briefing: Projects, Undo and Tools in the Cardboard Plugin**

Cardboard is an AI video editor offered through the Claude marketplace. A user of the Cardboard app in Claude describes a video, supplies clips, photos, recordings or a link, and receives an edit to watch, change and export without leaving the chat.

**Playback and reversal.** All edits play in the chat, and any change the user makes can be undone.

**Project and job tools.** The plugin's listed tools for projects, timelines and jobs include:

- `account_usage`
- `apply_timeline`
- `cancel_job`
- `check_timeline`
- `create_project`
- `docs`
- `export_video`
- `job_status`
- `list_projects`
- `print_timeline`
- `project_status`

**Media tools.** Its listed tools for handling and analyzing media include:

- `caption_from_transcript`
- `capture_web_page`
- `detect_scenes`
- `detect_silence`
- `download_media`
- `filmstrip`
- `grab_frame`
- `list_media`
- `look`
- `matte_media`
- `measure_loudness`
- `probe_media`
- `process_audio`

**Timelines.** Three of the tool names refer to a timeline (`apply_timeline`, `check_timeline` and `print_timeline`), while Cardboard presents itself as serving people who need video without learning one. The user's part is to describe the desired video in words and review the edit as it plays in the chat.

**Storage and output.** Work does not belong to a single conversation. Cardboard saves each project to the user's Cardboard account, so it can be picked up in any chat, and a finished project exports as a 4K MP4.